**Q: I thought Claude could write the text of a report but I'd still have to build the charts elsewhere and drop them in. Is that right?**

That step isn't necessary. When you ask for a report in Claude.ai, Claude can generate charts and graphs directly from your numbers and embed them in the document. A quarterly sales report might include a revenue trend chart running month by month and a bar chart comparing the Enterprise, Mid-Market and SMB segments. Because the visuals are inside the report, readers see trends and comparisons right away and don't have to switch to separate files. Mention embedded charts in your request, along with the metrics you want them to show.